**Will the Console warn me about customers with no refresh token?**

*Some early Linked billing customers may have approved without offline access. Does the Claude Console catch that when I turn off operator-only authentication?*

It doesn't. Operator-only authentication lets your operator service account bill linked customers without their access tokens, and when you turn it off the Console checks three things only: that your app has `billing:attribution`, `offline_access`, and a default workspace.

Two checks are yours to make beforehand. Confirm that your store holds a refresh token for every linked customer, and confirm that requests with their access tokens work. A customer who approved without `offline_access` gets a refresh token by approving again. All of this is part of the Claude Platform OAuth beta.